A podcast-archive search tool packs transcripts into a single prompt. Its developer uses an old rule of thumb, about 750k words per million tokens, to decide how many episodes fit. On Claude Opus 5 that estimate lets through far too much text.

The rule comes from models before Claude Opus 4.7, which fit about 750k words in 1M tokens. Claude Opus 4.7 introduced the current tokenizer, the component that turns text into tokens. With it, 1M tokens is roughly 555k words, or about 2.5M Unicode characters.

For the 1M-token context window of Claude Opus 5, he should plan around 555k words. A 700k-word set of transcripts would have fit within 1M tokens on a model before Claude Opus 4.7, but it overshoots on the current tokenizer. These figures are approximate, so his packing logic should leave some margin.